The `anthropic-beta` header sent when Terraform reads a Bundle's attachment to a Slack channel or workspace can draw on three places. One value, `experimental-claude-tag-2026-10-21`, is always included and needs no configuration. The `betas` set on the Anthropic Terraform provider contribute their values too. Anything further goes in a List of String on the data source itself, also called `betas`, which is the sole optional argument of `anthropic_beta_claude_tag_bundle_target`.

```hcl
betas = ["..."] # added to experimental-claude-tag-2026-10-21 and the provider's betas
```